**Q: On my Mac, I want Claude Code to clone a helper repo into my project folder while the sandbox is on. Is there a setting for that?**

Yes. Claude Code 2.1.346, released on December 11, 2026, added the setting `sandbox.allowNewRepositories` for macOS. With it turned on, commands that run inside the sandbox can clone git repositories or create new ones inside your project. Two conditions came with it: the setting was added for macOS, and it covers repositories inside the project. Run `claude --version` to check which version you have installed, then turn on `sandbox.allowNewRepositories` so that a sandboxed command can do the clone.